# Timeline of a reg-feed-watcher run, from watchlist to the lawyer's choice

This sequence follows the reg-feed-watcher skill, which belongs to the regulatory-legal plugin in Anthropic's claude-for-legal repository and reports new regulatory items.

1. **The watchlist is loaded.** The watchlist names the regulators to follow. If it is empty, the run ends here, and Claude is told to say: "The watchlist in your configuration is empty. I can't pull feeds without knowing which regulators to watch. Run `/regulatory-legal:cold-start-interview --redo` or edit `~/.claude/plugins/config/claude-for-legal/regulatory-legal/CLAUDE.md` and add at least one regulator."

2. **Items are pulled, classified and enriched.** The skill assigns materiality tiers without reading every item in full. Only items that pass the materiality filter are candidates for deep reading.

3. **Handoffs take place.** An NPRM (proposed rule) ranked above "skip" gets its comment deadline recorded in the comment-tracker automatically when tracking is enabled. For an "always material" item that probably affects a policy, Claude is to offer a policy-diff run. Should that diff reveal a gap, gap-surfacer tracks it.

4. **The output closes with a decision tree.** The tree of next steps is defined under `## Outputs` in the plugin's CLAUDE.md and has five default branches:
   - draft the X
   - escalate
   - get more facts
   - watch and wait
   - something else

   The skill calls these "a starting point, not a lock-in" and asks Claude to tailor the options to what the check just produced.

5. **The lawyer chooses.** The skill assigns the final selection to a person: "The tree is the output; the lawyer picks."